Whatever a platform sends under a customer's user profile ID is attributed by Anthropic to that customer, and verification traffic is no exception. This matters when checking Enterprise Frontier Safeguards (EFS) on Claude Platform. In the case where the platform holds the bucket, the check consists of sending test requests with the customer's ID through the workspace with EFS on, so the content of those tests needs to be harmless.